**New to this. I'd like my agent to run the test suite without approval, but I don't want to pre-approve every shell command. Possible?**

Yes, with a scoped allow rule, which is a tool name followed by a pattern in parentheses. In the Claude Agent SDK for Python it looks like this:

```python
allowed_tools=["Bash(npm test *)"]
```

Calls matching `npm test *` are auto-approved. The rule doesn't block the remaining `Bash` calls. Any of them that needs approval falls through to the permission mode, the session-wide setting that governs tool use. By contrast, a bare tool name in the list auto-approves most calls to that tool. In TypeScript, put the entry in `allowedTools`.